# Deciding Whether the Electron Meeting Embed Use Case Fits

The Zoom plugin is a partner-built Claude plugin in the `anthropics/knowledge-work-plugins` GitHub repository, made for planning, building and debugging Zoom integrations. Among the use cases filed under its general skill is one called Electron Meeting Embed, which is meant for putting Zoom meetings inside a desktop application built with Electron.

Three questions tell a developer whether this use case matches a project.

**Is the product a desktop app shipped with Electron?** The use case is written for that kind of application, so this is the first thing to confirm.

**Do the app's workflows call for native-like meeting controls?** The plugin names this need as one of the signs that Electron Meeting Embed applies.

**Does the app need more than basic join and leave?** The use case is aimed at apps that require further meeting modules, and it gives four examples: recording, participants, share and raw data.

When those three conditions describe the project, the use case supplies a skill chain, meaning an ordered list of the plugin's skills to work through. The chain has two entries:

1. `meeting-sdk/electron`
2. `zoom-oauth`

The order is part of the guidance: the Electron Meeting SDK skill comes first and the OAuth skill follows it. For further reading, Electron Meeting Embed lists three references, titled Electron Meeting SDK Skill, Lifecycle Workflow, and Deprecated and Contradictions.